**Create Plugin (Claude API)**

Create Plugin is an endpoint in the organization Plugins resource of the Claude API. A call to it uploads the files of a version, and the API uses them to create two things: a new Plugin owned by the organization and that Plugin's first version.

```
POST /v1/organizations/plugins
```

The path carries no `{plugin_id}` segment, unlike the endpoints that get, update or delete an existing Plugin.